**Streaming from `/v1/chat/completions`, billed to a linked customer. Status 200, but the stream ended with no `[DONE]`. Billing problem?**

Read the last `data:` line. In linked billing on the Claude API (beta), a reply on this endpoint can be cut by the error named `linked_organization_billing_unavailable`, usually because the customer organization's credit ran out, though a suspension can do it too. The status is already `200` at that point.

The final `data:` line then carries an OpenAI error object with `billing_error` in `error.code`, and no `[DONE]` follows it. This endpoint puts the error type in `error.code`, so you won't find the longer code name there. Ask the customer to buy credits or check their account.